**What do I need in place before I can set EFS keys and buckets for a Google Cloud project?**

Three things are required to use the data controls API, the beta Claude API feature that sets Cloud Storage buckets and optional Cloud KMS keys for Enterprise Frontier Safeguards (EFS) on Google Cloud's Agent Platform:

1. A Claude Console organization, and it must be one that isn't managed through a cloud provider.
2. Proof of ownership for every project involved, which means each project that sends requests and each project that holds a key or bucket.
3. Approval from Anthropic to set keys and buckets.

Your Anthropic account team's setup guide explains how to meet each requirement. EFS itself is also in beta.